Forty possible to-dos turned up when a music festival's logistics backend reconnected to the agent arranging stage equipment. Most looked finished or abandoned, and the developer wanted a rule for crossing them off.

Claude Managed Agents (beta, header `managed-agents-2026-04-01`) gives one for sessions with async tools. After collecting custom tool calls and calls whose `evaluated_permission` is `ask`, remove four groups:

1. Calls that have a result on the thread that made them.
2. Built-in or MCP calls that have a confirmation on that same thread.
3. Calls from a `terminated` thread, because it accepts no further input.
4. Calls from an idle thread whose latest `session.thread_status_idle` event has `retries_exhausted`.

The backend checks whatever remains against its own record of started calls, so nothing is started twice, and then answers the calls that are left.